**Scaling the Git worktree approach to parallel Claude Code**

The Git worktree approach gives every Claude Code instance a complete project copy on its own branch, and it scales to as many parallel instances as you can manage. A four-way setup uses four VS Code windows showing the same project files, with one task in each: updating document tests, adding logging, adding note-taking tools and adding a subtract tool. All four are developed simultaneously in isolated environments before the work is brought together.